Nothing about a part changes when a customer only pushes back on price, so CAD stays closed and the hours step is not run again. The new price is worked out from values already stored for each operation as it was priced: rung, path, setup and run. Setup is re-amortized from those same values when the quantity changes. In the Claude for Manufacturing plugin's `quote-build` skill, this stored data is the operation record described in `hours-ladder.md`.